**Verification in Claude Code**

Verification means giving Claude a way to check its own work, and it is the Claude Code team's number one tip. It markedly improves the quality of the final result: once Claude can close the feedback loop on its own, it iterates until the output is right. The form depends on the domain and can be bash commands, test suites, simulators or browser testing. The team advises investing in domain-specific verification for Claude Code.